A recurring task such as a monthly close process can be captured after a single walkthrough by the user. Anthropic's Operations plugin (GitHub repository anthropics/knowledge-work-plugins) turns that walkthrough into a repeatable runbook, a document of step-by-step procedures, with checklists, troubleshooting and escalation paths. Existing operational runbooks can be updated as well as new ones created. The README's example is typed `/runbook monthly close process`, and the slash command behind it is `/runbook`.